**Decision guide: where to look in `/summarize` output**

The research-agent demo in Anthropic's anthropics/claude-agent-sdk-demos repository includes a `/summarize` slash command, which has Claude read the saved research notes and summarize them. What you should open depends on what you need to decide.

**Choosing a file.** The command calls for two text files with a timestamp in each name:

```text
files/reports/executive_summary_[timestamp].txt
files/reports/detailed_findings_[timestamp].txt
```

If you have time for a single page, take the first, since it is specified as a 1-page summary. When you need the full analysis, take the second.

**You want something to act on.** Go to Key Insights. Claude is asked to limit these bullet points to the top 5-7 most important findings, to rank them by significance and to make each one actionable.

**You suspect that a finding is shaky.** Check Contradictions and Uncertainties. This part collects the areas where sources disagreed with one another and the information that couldn't be verified, and it lists topics needing more research.

**You are planning the next round of research.** Knowledge Gaps is the relevant part. It records the questions that couldn't be answered and the areas where information was limited, then recommends follow-up research.

A reader who intends to act on a top-ranked insight can use these parts together: find the insight, see whether its subject also appears among the disagreements or unverified items, and then see whether follow-up research is recommended for it.